What We're Looking For, the fifth part of a job post in the Job Post Structure Guide (job-post-builder skill, Anthropic's Small Business plugin), is split into two lists: Required and Preferred (nice to have). The Required list stays tight because each line acts as a filter. The guide's test for an item is "Would we reject a strong candidate who didn't have this?" If the answer is no, the item moves to Preferred, which holds things that would make a candidate exceptional but aren't dealbreakers.